**Keep listening or quit once the work is gone?**

An empty work queue leaves a poller for self-hosted Claude Managed Agents (beta) with two possible courses: it can go on waiting for sessions, or it can stop polling. You pick between them when using the SDK work poller, which is `work.poller()` in Python, `new WorkPoller()` in TypeScript and `environments.NewWorkPoller()` in Go. The option that makes it stop on an empty queue is `drain`, or `Drain` in Go.